Out of 139 members of a university leadership team, 123 were actively using Claude. Over the October-to-April period at the same institution, peak daily active users among students grew 394%, while the staff figure grew 214%. Between 80% and 90% of licensed users were active each week, and the majority of their conversations included uploaded files rather than text alone. These adoption figures come from Anthropic's case study on the Claude Enterprise deployment at Syracuse University.